A developer who wants a reference sample of Zoom's preflight diagnostics can look at zoom/probesdk-web on GitHub. Official documentation sits in two places, developers.zoom.us/docs/probe-sdk/ and marketplacefront.zoom.us/sdk/probe/index.html. All three locations concern the Zoom Probe SDK, and they are the external references given by probe-sdk, a background skill of the Zoom plugin in Anthropic's knowledge-work-plugins repository.